`ConfigChange` is the Claude Code hook event that runs when a configuration file changes during a session. It has two uses: auditing settings changes, and blocking the reload that Claude Code would perform after the change. Blocking has one exception. Changes whose source is `policy_settings`, meaning `managed-settings.json` or a file in `managed-settings.d/`, can't be blocked, although the hook still fires for them when such a file on the machine changes.